**I'm fairly new to Claude Code and a bit lost on the terms. I assumed that when the Claude Code Setup plugin suggests "subagents", it means the things that auto-format and lint my code. Is that what they are?**

Not quite; those belong to a different category. In the Claude Code Setup plugin, auto-format and auto-lint fall under Hooks, which covers automatic actions. Blocking sensitive files is the third hook example in the plugin's README. The Subagents category covers specialized reviewers, and the examples are reviewers for security, performance and accessibility. A suggestion to lint code automatically would be a hook recommendation, while a suggestion to add an accessibility reviewer would be a subagent recommendation. The plugin's skill has Claude recommend the top 1-2 automations in each of these categories.